**Telling Claude how a wait ended**

Three outcomes are possible when an application ends Claude's wait for async tool output in the Claude API (on a model that supports async tools). If the message delivers a late result for an earlier call, whether running or final, write `A result arrived.` If it delivers none and work continues, write `No news. The wait ended after {seconds} seconds.`, filling in the whole seconds held, or `0` for an immediate answer. If it delivers none and nothing remains in progress, write `No call is running.` These strings are Anthropic's recommended `content` for the `tool_result` that answers a `wait` call; the API doesn't verify them.